**Causes of Excel's offer to repair an openpyxl file**

Excel may offer to repair a workbook that carries an empty or repeated table header, a defined name beginning with `=`, or a number format whose quote never closes (`'0.00 "USD'` is an example). Such errors reach the saved file unchanged, since no step corrects them along the way. Anthropic's xlsx skill lists all three among its openpyxl gotchas, under the warning that nothing mends a malformed workbook.